# Post-incident review: a newsletter drafting service after its move to Claude Sonnet 5

**What happened.** A team pointed its newsletter drafting service, which calls the Claude API, at Claude Sonnet 5. Every request came back with a 400 error.

**Cause.** The service set `temperature` on each call so that drafts would read differently from week to week. Claude Sonnet 5 returns a 400 error when a request sets `temperature`, `top_p`, or `top_k`. The restriction is new for Sonnet-class models, so the team's earlier Sonnet integration had never run into it.

**Fix.** The team deleted `temperature` and searched its code for `top_p` and `top_k`, because a migration has to remove all three. The job of varying the drafts moved into the system prompt, which is where tone and variety are steered on Claude Sonnet 5.

**Follow-up 1: voice.** Long-form prose style might shift with any new model, so the editors compared their style prompt against Claude Sonnet 5's baseline. The newsletter's voice is conversational, and they added:

```text
Use a warm, collaborative tone. Acknowledge the user's framing before answering.
```

**Follow-up 2: scope.** The prompt described how to format the lead story. Claude Sonnet 5 formatted that story and left the others alone. The model reads prompts literally, particularly at lower effort levels: it does not silently extend an instruction from one item to the next, and it does not infer requests that nobody made. The team stated the scope:

```text
Apply this formatting to every section, not just the first one.
```

**Actions for the next migration to Claude Sonnet 5.** Remove the three sampling parameters first, retest any prompt that defines a product voice, and check each formatting rule for an explicit scope.